**Choosing which repository files go into a Claude project**

Token limits cap how much repository content is practical to give Claude, so the files that matter most to the task should be the ones you include. For a question about how request authentication works, that means picking the files and folders that handle authentication. The recommendation applies when you add repository content to a private Claude project (a workspace whose chats share background documents) through the GitHub integration, where it goes by the name "select files thoughtfully."